**My network team asked what they need to open up for our Claude Enterprise MCP tunnel deployment. We also use an IP allowlist and a forward proxy. What do I tell them?**

Ask them for a firewall that allows DNS and outbound connections on TCP 443 to the hostnames that the tunnel requires.

Because your organization has an IP allowlist, an Owner must add the egress address of the deployment, or of its forward proxy, to that list.

The forward proxy affects the order of work: set it up first, before you install the tunnel stack. You can skip that step if you already did it for this install, or if you're following the "Add a host" procedure, which copies the first host's files.